**Q: I put an `owner:` line in my eval case's `prompt.md` so teammates know who wrote it, and now `claude plugin eval` errors out. Isn't frontmatter free-form?**

No. In a Claude Code plugin eval case, any unknown key in `prompt.md` frontmatter is an error. The accepted fields are `schema_version`, `name`, `description`, `tags`, `plugins`, `runs`, `expected_outcome`, `model`, `max_turns`, `timeout_seconds`, `allowed_tools`, `disallowed_tools`, `append_system_prompt`, and `env`.

Move your note into `description` or `expected_outcome`. Both exist for human readers, and neither is used at run time. You also rarely need to write `schema_version`, the case format version, because a case written as `prompt.md` gets `"1.1"` automatically. Plugin evals require Claude Code v2.1.269 or later.

```markdown
---
description: Written by the build team. Checks the changelog skill.
expected_outcome: Claude drafts a changelog entry.
---
Write a changelog entry for the latest change.
```